Late on a Thursday, Ingrid, an administrator at a publishing house on a Claude Enterprise plan, wants to let Claude reach a newly approved app. She plans to switch it on quietly, try it herself and announce it the following week.

That plan misreads how connector access works for Claude Cowork. Connectors link apps and services so that Claude can retrieve data and take actions within them. Access is governed first by an org-wide on/off switch, then per group through custom roles. When Ingrid enables a new connector, everyone on a built-in role gets it at once, and so does everyone whose custom role allows it.

Her rollout communications should therefore be ready at the moment she enables it. Many connectors are not usable until each user links their own account, so the announcement should include directions to authenticate if individual OAuth setup is required.